# Worked example: routing MCP tool calls by region with `x-mcp-header`

An MCP server runs SQL on Google Cloud Spanner, and a load balancer in front of it should route each call by region. The region is a tool argument inside the request body. Version 2026-07-28 of the Model Context Protocol specification offers the `x-mcp-header` extension property for this case. On the Streamable HTTP transport, it mirrors a chosen parameter into an HTTP header, so load balancers, proxies and WAFs can act on the value without parsing the body.

The property goes directly inside the JSON Schema of the parameter to be mirrored:

```json
{
  "name": "execute_sql",
  "description": "Execute SQL on Google Cloud Spanner",
  "inputSchema": {
    "type": "object",
    "properties": {
      "region": {
        "type": "string",
        "description": "The region to execute the query in",
        "x-mcp-header": "Region"
      },
      "query": {
        "type": "string",
        "description": "The SQL query to execute"
      }
    },
    "required": ["region", "query"]
  }
}
```

Its value fills the `{name}` part of `Mcp-Param-{name}`. A call with `"region": "us-west1"` makes the client add `Mcp-Param-Region: us-west1` to the HTTP request.

**Is the value allowed?** `Region` meets each MUST-level rule. It is not empty, it matches HTTP field-name token syntax (`1*tchar`, RFC 9110 Section 5.1), it has no control characters such as CR (`\r`) or LF (`\n`), and no other `x-mcp-header` value in this `inputSchema` equals it when case is ignored.

**Is the parameter allowed?** Only string, integer and boolean parameters qualify, and `region` is a string. Type `number` is not permitted, and integer values must lie between −2^53+1 and 2^53−1. The property must also be statically reachable from the schema root.

**Is it safe to expose?** Intermediaries can see header values, so passwords, API keys, tokens and PII SHOULD NOT be marked this way. A region name is none of these.